**Q: Same trimmed-history pattern on Claude Haiku 5.5: one request got a 400, another went through fine. Bug?**

Both outcomes are expected. On Claude Fable 5.1, Claude Opus 5.5, Claude Sonnet 5.5 and Claude Haiku 5.5, when `prefix_mismatch_behavior` is unset, a request that fails the preserved-thinking check (a replayed `thinking` block no longer matches the earlier conversation) might or might not get a 400. One result promises nothing about later requests, so a success is no evidence that you are exempt. Amazon Bedrock and Google Cloud Vertex AI add a date rule: the 400 applies to accounts and projects that first used Claude there on or after August 31, 2026, while earlier ones might or might not get it.